**Q: Launch is next month and we expect about 4 million input tokens a minute on Claude in Amazon Bedrock. Do we need Anthropic's sign-off to get there?**

No additional Anthropic approval is needed at that level, but you do have to request the increase. The default quota is 2 million input tokens per minute (TPM). You can request up to 5 million input TPM and 500,000 output TPM without additional Anthropic approval, and 4 million input TPM is inside that range. Check your output estimate against the 500,000 figure too.

Request counts are limited separately. AWS enforces requests-per-minute (RPM) limits on the Bedrock side, so if RPM turns out to be the constraint, contact AWS Support for an adjustment.